**Q: Which tab holds what, and which button finishes an edit on a live Linked billing app? I keep hunting around the Claude Console.**

For Linked billing apps in the Claude Platform OAuth beta, the **Appearance** tab has the name, logo, and homepage, and the **Settings** tab has the redirect URIs. On a live app, the flow depends on what you edit:

- **Name, homepage, or redirect URIs:** click **Save changes**. Nothing is saved yet, because a dialog box opens first. Finish with **Save and send**, which saves the edit and submits it for review.
- **Logo:** upload or remove it, then click **Send to review** in the dialog box. Canceling keeps the logo as it was.

These edits limit new connections to test users until approval. With invoiced billing, no change starts a review.